Right after you send an answer or a message, the server may be starting to run a thread again, and an error can arrive at that point. In Claude Managed Agents (beta) with async tools, this can happen to any thread, whether or not it is the primary one. The error is the same kind of stop at which a message ends scripts on the primary thread: an `exhausted` error from outside a model request, meaning a `session.error` whose `retry_status` type is `exhausted`.